A legal publisher's style guides live in deeply nested folders with names like `Court Rules (2024)`. Nadia copied that tree as it was into the instruction package that her MCP server gives Claude.

The package is a skill served with the MCP Skills extension. Her customer is an Enterprise organization with security scanning turned on, so Anthropic scans the skill even though the server is a custom connector. Skills from directory connectors are scanned too. File paths in a scanned skill are limited to 400 bytes and 10 segments, and the skill's own folder counts as a segment. Paths should use letters, digits, `.`, `-`, and `_`.

Spaces and parentheses fall outside that set, so Nadia renames the folder `court-rules-2024`. She also flattens the tree so no path exceeds 10 segments. A path such as `pdf/templates/form.md` uses three: the skill folder, one subfolder, and the file.